Two translators at the same agency compare the instructions they give an AI model for glossary drafts. One uses four sentences, the other a full page, and both get dependable results. Which of them has written the better one?

By the standard in Anthropic's guide "Best practices for prompt engineering for 2026," the shorter version wins if it is equally reliable. The guide concludes that "the best prompt isn't the longest or most complex. It's the one that achieves your goals reliably with the minimum necessary structure." It frames prompt engineering as communication: helping the AI understand your intent as clearly as possible.

The method it recommends is to start with the core techniques (be specific, be clear, provide context) and use them consistently. Advanced techniques, such as chaining several prompts in sequence, are layered in only when they solve a specific problem.